**Code review: a shutdown script that skips the sandboxes**

This script was proposed for quieting a self-hosted Claude Managed Agents deployment on Kubernetes during a backup restore, just before the restored database is renamed into place:

```bash
kubectl -n cma-server scale deployment/$server --replicas=0
kubectl -n cma scale deployment cma-dispatcher --replicas=0
```

**Comment 1: `$server` is never set.** Look up the server Deployment by its role label and print the result. Empty output calls for a check that `kubectl` points to the right cluster.

**Comment 2: the order is reversed and incomplete.** The dispatcher, the component that manages sandboxes, goes first, followed by the sandbox pods and then the servers. Everything must be down before the swap, or sessions created since the backup can lose their files before anyone copies them.

**Comment 3: nothing waits.** Each scale-down needs its `kubectl wait`, with a `2m` timeout for dispatcher pods and `90s` for server pods.

**Comment 4: automated sync is not addressed.** If Argo CD or a similar tool manages this deployment, its sync can undo the changes and restart what the script stopped. Disable it first, and re-enable it only once everything is running again and the tool's source matches what was deployed.

Revised version:

```bash
server=$(kubectl -n cma-server get deployment -l anthropic.com/role=server -o jsonpath='{.items[*].metadata.name}')
echo "$server"

# Repeat these three commands per environment, with its namespace after -n
kubectl -n cma scale deployment cma-dispatcher --replicas=0
kubectl -n cma wait --for=delete pod -l anthropic.com/role=dispatcher \
  --field-selector=status.phase=Running --timeout=2m
kubectl -n cma delete pod -l anthropic.com/role=sandbox

kubectl -n cma-server scale deployment/$server --replicas=0
kubectl -n cma-server wait --for=delete pod -l anthropic.com/role=server --timeout=90s
```